**Do company-wide checks still run when work is delegated?**

Carla administers developer tooling for sixty engineers. She has set up a script that runs before shell commands in Claude Code, and she wonders whether it is bypassed whenever Claude passes a task to one of its specialized helpers. Her fallback plan is copying the check into every helper's file.

That copying is unnecessary. The helpers are subagents, and her script is a tool event hook. In Claude Code, hooks on tool events from settings files, managed policy settings, and plugins all apply inside subagents. The tool events include `PreToolUse`, which fires before a tool is used, and `PostToolUse`, which fires afterward.

Hooks defined in `settings.json` are session-wide, and they fire for a subagent's tool calls the same way they do in the main conversation. Carla can keep her check in a settings file, in managed policy settings, or in a plugin.